**Can I list only the files from one Managed Agents session?**

*I've got lots of Claude Managed Agents sessions going, and when I list files I really only care about the ones belonging to a particular session. Is there a filter for that, or do I sort it out myself?*

There is a filter. The Files API's `scope_id` parameter restricts a file list to the files of one session, and it works under a Managed Agents beta header.

Because this is a Files feature in beta, Anthropic's SDKs reach it through the Files beta namespace instead of the stable one. In Python, that means calling `client.beta.files` rather than `client.files` and passing the Managed Agents beta in `betas`. In Go, use `client.Beta.Files` and put the beta in `Betas`.